**Q: I assumed the Cookbook's chief of staff agent always asks for sign-off before doing anything, but the final demo went ahead and wrote the report. Is something broken?**

Nothing is broken. Plan mode, in which the agent proposes a plan for you to approve before it takes any action, is switched off in the final demo of the Claude Cookbook chief of staff notebook (Python Claude Agent SDK). The line that enables it, `permission_mode="plan"`, is commented out, so the agent acts directly. Uncomment it in the call to `send_query()`, the notebook's wrapper around the agent loop:

```python
from chief_of_staff_agent.agent import send_query

result, messages = await send_query(
    "/budget-impact hiring 3 senior engineers. Save your insights by updating the 'hiring_decision.md' file in /output_reports or creating a new file there",
    permission_mode="plan",  # Enable this to use planning mode
    output_style="executive",
)
```

With that argument present, you get a plan to review first.